`--workspace-id` never reaches the Workload Identity Federation token exchange in the `ant` CLI for Claude Platform. The CLI also differs from the Anthropic SDK over `ANTHROPIC_WORKSPACE_ID`, which it passes into the exchange only through a federation profile. This matters when the federation rule is enabled for all workspaces or more than one. For such a rule, give the CLI a federation profile that sets `workspace_id`, and set `ANTHROPIC_PROFILE` to that profile's name.